# Exam questions with model answers: federated Claude API clients on AWS

The topic is Workload Identity Federation (WIF), where an Anthropic SDK exchanges a token from AWS STS `GetWebIdentityToken` for Claude API access.

**1. A Python function `get_sts_web_identity_token` calls STS and returns the token string. Build the client and print a reply from `claude-opus-5-6`.**

```python
import os

import anthropic
from anthropic import WorkloadIdentityCredentials

client = anthropic.Anthropic(
    credentials=WorkloadIdentityCredentials(
        identity_token_provider=get_sts_web_identity_token,
        federation_rule_id=os.environ["ANTHROPIC_FEDERATION_RULE_ID"],
        organization_id=os.environ["ANTHROPIC_ORGANIZATION_ID"],
        service_account_id=os.environ["ANTHROPIC_SERVICE_ACCOUNT_ID"],
        workspace_id=os.environ.get("ANTHROPIC_WORKSPACE_ID"),
    ),
)

message = client.messages.create(
    model="claude-opus-5-6",
    max_tokens=1024,
    messages=[{"role": "user", "content": "Hello from AWS"}],
)
print(next(block.text for block in message.content if block.type == "text"))
```

A complete answer places `WorkloadIdentityCredentials` in the `credentials` argument. In this model answer, only the workspace ID is read with `os.environ.get(...)`, and the rule, organization and service account IDs use `os.environ[...]`.

**2. How often is STS contacted?**

Where the SDK's identity-token option accepts a token provider, STS is called again on each refresh.

**3. The function fails because boto3 reports that the operation does not exist. Give two checks.**

First, create the STS client with a region, as in `boto3.client("sts", region_name="us-east-1")`, since `GetWebIdentityToken` is served only by regional STS endpoints. Second, verify that the workload's AWS SDK version includes the API.

**4. Name the counterpart of Python's `identity_token_provider` in the other Anthropic SDKs.**

Java uses `IdentityTokenConfig`, and Rust uses `.identity_token()`. Go has `option.WithFederationTokenProvider()`. C# spells it `IdentityTokenProvider`, TypeScript `identityTokenProvider` and PHP `identityProvider`.